Listing instances, getting basic information on an instance, and listing the disks attached to one are three inspection tasks with tool names to match in a Claude marketplace plugin. Those names are `list_instances`, `get_instance_basic_info` and `list_instance_attached_disks`. All three come from the MCP server published on the marketplace as Google Compute Engine.